`option.WithMiddleware` is how request middleware is added in the Anthropic Go SDK. It has two neighbors in the `option` package that are worth telling apart. `option.WithHTTPClient` replaces the default `http.Client` with one that you supply, and `option.WithDebugLog(nil)` is a request option that might help while you debug. The snippet shows the last two on a client.

```go
client := anthropic.NewClient(
	option.WithHTTPClient(&http.Client{}),
	option.WithDebugLog(nil),
)
```